Two kinds of trouble keep turning up in a bowling alley's lane-booking assistant. Sometimes the booking server can't be reached. At other times Claude asks for a booking and leaves out the required date. The developer has started sketching a separate reply format for each.

A single mechanism in the Claude API handles both. The booking function is a client tool, one that the developer's code executes, and each call to it is answered with a `tool_result` block. That block's optional `is_error` field is set to `true` when the tool fails while running, as with a network error, and also when the call itself is invalid, as with a missing required parameter. Only the message in `content` differs.

```json
{ "type": "tool_result", "tool_use_id": "toolu_01", "content": "ConnectionError: booking server unreachable", "is_error": true }
```

```json
{ "type": "tool_result", "tool_use_id": "toolu_01", "content": "Error: Missing required 'date' parameter", "is_error": true }
```